**Q: I figured the "account" route in the Claude Cookbook support router was a friendly general helper for profile questions. Is that right?**

Not quite. In the Python routing example of the "Basic workflows" recipe (December 19, 2024), the `"account"` prompt casts the model as an account security specialist, and its tone line is "Maintain a serious, security-focused tone." The reply starts with "Account Support Response:". From there the model is told to prioritize account security and verification, give clear steps for account recovery or changes, include security tips and warnings, and set clear expectations for resolution time. The "professional but friendly" tone belongs to the billing route instead. These prompts are samples that demonstrate routing, in which each ticket goes to a specialized prompt, and are not production code.